A text adventure game runs sessions that last for hundreds of turns. Its developer wrote a summarizer by hand: a separate prompt condenses old turns, and the result is pasted in at the top of the history.

On-demand compaction in the Messages API does this job. It is in beta on the Claude API with the `compact-2026-09-04` beta header, and it works in three steps:

1. Send a Messages request with the header, the messages to condense, and the top-level `compaction` parameter.
2. Read the signed `compaction` block that the API returns. It summarizes the messages you sent.
3. On later requests, send that block first, in place of those messages.

For the game, the early chapters drop out of the request and the `compaction` block takes their position at the start. New player turns follow it, and the hand-written summary prompt can be retired.